**The "use a command-type hook instead" error in Claude Code**

Seeing "use a command-type hook instead" means that a hook of the wrong type was attached to one of three events. Claude Code began showing this wording on May 14, 2026, in version 2.1.142. The hook types that triggered it were agent and prompt, and the events concerned were `SubagentStart`, `Setup` and `SessionStart`.